**I figured undelivered Managed Agents webhooks wait in a queue until my service recovers, so I use them as my record of every session transition. Safe?**

No, webhooks aren't a durable log. For each endpoint and event, Claude Managed Agents (beta) gets up to three delivery attempts from Anthropic, spaced by jittered exponential backoff between 5 and 120 seconds. Each attempt carries the same `event.id`. A response that triggers auto-disable, such as a `3xx`, is never retried.

When the last attempt fails, the event is dropped. It isn't queued for later delivery, and nothing signals that it was lost. If you need to observe every transition, reconcile by listing or fetching the resource through the API.